Deprecation of Zoom Apps SDK APIs typically happens gradually, according to the migration guide in the Zoom plugin's zoom-apps-sdk skill. First the API is marked deprecated in the docs. Next, `unsupportedApis`, the list returned by `zoomSdk.config()`, starts including it in newer clients. Finally the API stops working in future client versions. The guide's stated best practice is to check `getSupportedJsApis()` at startup and implement fallbacks.

```javascript
const { supportedApis } = await zoomSdk.getSupportedJsApis();
```